**Q: I'm pretty new to this. Sometimes all I know about a lead is something vague like "CEO of Figma". I heard the Apollo plugin for Claude can still look a person up from that. Is that true?**

Yes, that's the job of the `/apollo:enrich-lead` skill in the Apollo plugin for Claude Code and Cowork. It handles fuzzy lookups, and "CEO of Figma" is the example that its README gives. When an exact match fails, the skill falls back to search.

You can give it a name, a company, a LinkedIn URL or an email. It returns a complete contact card with the person's email, phone, title and location, details about their company, and suggested next actions. People enrichment costs 1 Apollo credit per person.